Teams using Claude need a way to locate suitable tools and services, and the companies that build those tools and services need a way to reach such teams. According to Anthropic, one destination addresses both: customers get a single place to find what expands their use of Claude, while builders and partners get an easier route to those customers. That destination, launched on September 23, 2026, is the Claude Marketplace.